Three hours into a literature review, an agent has downloaded papers and built tables of extracted results in its workspace. The university lab that runs it wants a spending limit but fears that hitting the limit would destroy those files and force a restart.

A session budget in Claude Managed Agents does not end the session. This budget is a hard ceiling on what the session consumes, priced at public list rates. When the total reaches the cap, the session pauses and goes `idle` with `stop_reason: budget_reached`. That state differs from `terminated`, which is irreversible. The conversation history and the sandbox, the container where the agent's tools run, are both preserved.

To carry on, the lab either changes the cap or removes the budget, and the paused work resumes automatically. A new cap must be strictly greater than the list cost already consumed, and a removed budget can never be added back.